A platform engineer plans to tidy the Claude Code managed settings on several Linux servers and simplify the company's launcher, the program that starts Claude Code on those hosts. Developers have already continued saved sessions there with `/resume` in Claude Desktop on Amazon Bedrock, and he expects an error if his edits loosen anything.

No message will appear. Any managed settings that a host has or gets must keep holding the session to Amazon Bedrock: either an `allowedProviders` list with only `bedrock` and `mantle`, or no such list and `"parentSettingsBehavior": "merge"`. The launcher must keep passing on every option and environment variable that it receives, apart from the credential it sets. Otherwise, a resumed conversation is no longer held to Amazon Bedrock.

Claude Desktop checks which provider the host uses up to the first message, and again only if the host's address is edited.